The engineering director at a hospital group has a wish list of systems for Claude to reach from Slack: the code host, the issue tracker, the internal documentation site, the electronic health record system, the patient messaging tool, and company email and calendar. He needs to know which ones to approve.

Claude Tag, the Claude app that works in Slack channels, is not covered by Anthropic's Business Associate Agreement, so it should be connected only to tools that never hold protected health information (PHI). The list sorts into three groups:

* **Connect:** the code host, issue tracker, and internal documentation, as long as they never hold PHI.
* **Leave unconnected:** electronic health record systems, clinical systems, and patient communication tools.
* **Wait:** email and calendar count as PHI-bearing and stay unconnected until the compliance team has confirmed otherwise.